The developer of a SQL practice tutor adds a cache marker only to every fifth student message. The unmarked turns still show some cache reads, so she concludes that the server now caches everything automatically.

Her tutor runs on message threads, the Claude API beta (header `message-threads-2026-08-12`) that stores a conversation so later requests carry only new messages. A thread doesn't cache the prompt for you. Prompt caching behaves exactly as it does without a thread, and the developer chooses where the `cache_control` breakpoints go. A request with no breakpoint might still read part of the conversation from the cache, which explains what she saw.

Caching each new turn takes a breakpoint on every request. A direct way is a top-level `cache_control` of `{"type": "ephemeral"}`, sent unchanged from the create request onward. Nothing is cached until the conversation, with `system` and `tools`, reaches the minimum cacheable length.